The plugin ran fine on the author's laptop, but on the sales team's machines its MCP server can't find the npm packages that it imports. The author, a JavaScript developer, had followed her usual habit and left `node_modules` out of the repository.

Her company distributes plugins to Claude Desktop on 3P (third-party) through a plugin marketplace, a `marketplace.json` catalog of Claude plugins. Claude Desktop doesn't run `npm install` for plugins from an organization's marketplace, so the packages must ship with the plugin. Whenever a plugin's hooks or MCP servers import npm packages, the plugin's `node_modules` folder has to travel with it. In a git-hosted marketplace she commits the folder to the repository. In a marketplace hosted over HTTPS, where each plugin is a zip archive, she includes the folder in the archive.